A developer of a dance studio's enrollment system plots failed searches on a timeline and notices that the missing chats cluster in one stretch. It begins when the company added its own encryption key to Claude Enterprise in October 2026 and stops in mid-December.

That stretch matches a known gap for customer-managed encryption keys (CMEK), the feature that encrypts an organization's Claude data with a key it controls. When an organization added its key before December 10, 2026, content added between key setup and December 10, 2026 might be missing from search. It might stay missing until it's next updated.

Not every item in the window is necessarily affected, so some chats from November could turn up normally. For a chat or project file that doesn't, the next update is what matters: items updated after the key is in effect are indexed under the organization's key.